"Redo later changes" is the step in a self-hosted Claude Managed Agents database restore where you reapply work that the restore undid. Agents, environments, vault credentials, and sessions all return to the state that the backup captured. With the old server running and its sandboxes still stopped, you connect a client to the server and repeat each change made after the backup. An agent that you archived after the backup, for example, has to be archived again.